"Get the structure of human hemoglobin as a PDB file" is the kind of message that starts an exploration of a protein in Claude. The same approach covers three other kinds of file: a molecule, a sequence alignment or a genome file can each be requested in plain words. Selecting Claude's result in a chat on a computer then brings up the matching interactive viewer from Claude Science, which the user adds to Claude beforehand.